**One spreadsheet, two directories: a file's path through a Claude Managed Agents session**

Two sandbox directories organize file handling in Claude Managed Agents (beta, header `managed-agents-2026-04-01`). Following a single CSV file through a session shows what each is for. The code uses the Python SDK, where `client` is the SDK client and `agent` and `environment` already exist.

```python
file = client.files.upload(file=Path("data.csv"))

session = client.beta.sessions.create(
    agent=agent.id,
    environment_id=environment.id,
    resources=[
        {"type": "file", "file_id": file.id, "mount_path": "/data.csv"},
    ],
)
```

The first directory, `/mnt/session/uploads/`, receives mounted files. The `mount_path` value is interpreted beneath it, so the agent finds this file at `/mnt/session/uploads/data.csv` rather than at `/data.csv`. Java and PHP developers spell the same field `mountPath`, while C# and Go developers write `MountPath`.

Imagine the task is to remove duplicate rows. What the agent sees in the uploads directory is a read-only copy. It can read every row, but the original upload is beyond its ability to modify, so the deduplicated table must be saved under a new path in the sandbox.

The second directory, `/mnt/session/outputs/`, is the way back out. If the agent saves the result as `/mnt/session/outputs/data_clean.csv`, the Files API exposes that file, scoped to the session. The developer lists it with `client.beta.files.list()`, filtering by `scope_id` and passing the required `managed-agents-2026-04-01` beta header, and fetches it with `client.files.download()`. Outputs are listed shortly after the agent finishes writing them, occasionally a few seconds after the session goes idle, so a missing file calls for another list request after a short delay.

On Amazon Bedrock, sessions get files without the Files API.